**How a busy folder can break a Claude Code plugin install**

Installing a plugin in Claude Code involves fetching a fresh copy of its files and then moving that copy into the version's folder inside the plugin cache. The move can fail, most often because some other program has the folder in use at that moment: a scanner still reading the new files, for instance, or a process re-creating the folder. Claude Code then prints `Could not move the new copy of this plugin version into <path>`, with a file-system code like `(ENOTEMPTY)` shown in parentheses.